**In-progress wording in merged blocks: when it misleads Claude**

In-progress wording such as "still running" or "so far" has different effects depending on the block that it came from. With async tools on the Claude API, after a response is left out of `messages`, the API accepts a block that joins a first running result's text with the final result. There, text claiming that work continues can lead Claude to call `wait`, the tool it uses to pause for results, and not report the outcome. Merged from a progress update, such words can stay, because the API tells Claude a late result's `status`.